**A plugin vanished after a scripted Claude Tag update**

A colleague connects a credential to a Bundle on Monday, and because of the service involved, claude.ai adds Anthropic's plugin for it. On Tuesday a script sends its saved list, which predates that plugin, and the plugin disappears. Manual edits in claude.ai, possible even in read-only mode, are lost the same way, and restoring a plugin isn't always possible. The fix is to read the live list and merge new additions before writing. The cause is Update Bundle Plugins in the Claude Tag API (beta, Claude Enterprise only), which removes every plugin left out.